**Header name and value format for Claude Tenant Restrictions?**

The header is `anthropic-allowed-org-ids`. Its value is a comma-delimited list of organization UUIDs, with no spaces between the values:

```
anthropic-allowed-org-ids: <org-uuid-1>,<org-uuid-2>,...
```

To allow a single organization, the value is just your own UUID. To allow several organizations, such as partners, list each UUID:

```
anthropic-allowed-org-ids: 550e8400-e29b-41d4-a716-446655440000,6ba7b810-9dad-11d1-80b4-00c04fd430c8
```

Your network proxy injects this header into requests to Claude, and Anthropic blocks access from any organization that isn't listed. Tenant Restrictions, which keep users on a corporate network to approved organizational accounts, are available to members of Enterprise plans and Console organizations.